An SDK maintainer finds, less than a month before a Model Context Protocol (MCP) specification release, that a passage in the frozen text makes clients and servers incompatible badly enough to block the release. She starts drafting a new proposal and looking for someone to sponsor it.

She needs neither. Under SEP-3398, the MCP process proposal accepted 2026-10-14, the last month before release is hard freeze, and the primary release manager coordinates each exception through the normal PR workflow. The primary confirms that the change meets the emergency criteria and documents the qualifying defect, why it cannot wait, the smallest proposed correction, and how it affects SDKs and release artifacts. The primary then opens a recorded vote on the corrective PR to the full Core Maintainer group. A separate SEP, a SEP sponsor, and a meeting presentation are all unnecessary.